**Decision Guide: When Intake Checks Come Back Empty in the Prior-Auth Skill**

Intake & Assessment is the single consolidated subskill that opens the Prior Authorization Review Skill in Anthropic's anthropics/healthcare repository. It runs from collecting the request and validating credentials and codes, through policy search, clinical data extraction and medical necessity assessment, to a recommendation listed as APPROVE/DENY/PEND. According to the skill's README, the default mode recommends APPROVE or PEND only and never DENY. The file `rubric.md` holds the configurable decision logic. Reviewers may meet three situations during validation.

**The provider's NPI (10-digit identifier) is not found or is inactive.** Claude is instructed to show an error and offer three choices:

1. Enter a corrected NPI and retry validation.
2. Continue, knowing the recommendation will be PENDING per the rubric.
3. Abort the review.

Choosing to continue, or a failed verification, means `provider_verified = False` must be stored. Under `rubric.md`, a request with no verified provider ends in PENDING status, with credentialing documentation requested.

**No coverage policy turns up.** The warning reads: "No coverage policy found for this service. This may indicate service not typically covered." Two choices follow, which are to go on with a general medical necessity review or to abort.

**A policy is found.** Alongside the policy ID and title, Claude is told to display a limitation notice. The policies come from Medicare's LCDs and NCDs, so if the review is for a commercial or Medicare Advantage plan, that payer's own policies may differ from the one retrieved.